**Lower and upper bounds on tool calls in the Claude API**

A useful way to read the `tool_choice` parameter is as a pair of bounds: the fewest tool calls a response may contain, and the most.

The type sets the lower bound. With `{"type": "auto"}`, the default, Claude decides, so the minimum is zero. `{"type": "any"}` requires at least one tool, and `{"type": "tool", "name": "..."}` requires the named one. `{"type": "none"}` rules tools out entirely.

The upper bound comes from a separate flag. Left alone, Claude may request several calls in one response. Adding `"disable_parallel_tool_use": true`, which any `tool_choice` value can carry, caps the count at one.

Where both bounds equal one, the result is exactly one call: `any` or `tool` together with the flag. That combination is unavailable on Claude Fable 5.1 and 5.2, Claude Mythos 5.1 and 5.2, Claude Opus 5.5 and 5.6, and Claude Sonnet 5.5 and 5.6, because these models return a 400 for `any` and `tool`. The cap still works on them:

```json
{"type": "auto", "disable_parallel_tool_use": true}
```

On Claude Opus 5.6 or Claude Fable 5.1, this value produces zero calls or one, never two.

The shape of the arguments is a third property, governed by neither bound. It is set on the tool definition with `strict: true`. On the models listed above, a strict tool under `auto` receives schema-valid arguments whenever `stop_reason` is `tool_use`. Pairing `strict: true` with `any`, which adds a required call to valid arguments, applies only to models that support forced tool use.